Not every Claude setting on a Slack channel follows the usual sync rule of updating differences and clearing anything that the repository omits. One setting can't be cleared at all, so a sync includes it only when the configuration gives it a value; that is the reply mode, which sets how Claude takes part in the channel. The other is the environment. The Claude Tag API (beta, Claude Enterprise organizations only) may refuse it, and the sync should then send the remaining settings again and tell an organization owner about the mismatch. That refusal is identified by `runner_pool_restricted`.